Docker Compose and Helm are the two ways to deploy the tunnel stack for an MCP tunnel on Claude Platform (research preview). Compose runs the stack on a single host, and Helm runs it on a Kubernetes cluster. Either one works with programmatic access, where the stack fetches the tunnel token automatically, or with the manual flow, where you supply the token yourself. Deployment is required: a tunnel created in the Claude Console carries nothing until the stack is running inside your network and has dialed in with that token.